**The `role_type` claim in the Zoom Cobrowse SDK**

`role_type` is the numeric claim in a Zoom Cobrowse SDK JWT that sets the role of the token's user. The Cobrowse authorization reference in the partner-built Zoom plugin defines two role types for it, each with its own value.

| Role | Value | Description |
|---|---|---|
| Customer | 1 | User sharing their browser |
| Agent | 2 | Support staff viewing session |